Every night, a museum's audio-guide team uploads files and submits batches of exhibit notes to Claude for rewriting. One morning a batch seems to have run twice, and the developer searches the AWS activity log for it. Webhook and workspace operations are listed, but the uploads and batches are missing.

On Claude Platform on AWS, the Claude API operated by Anthropic and accessed through an AWS account, AWS CloudTrail classifies those operations as Data events rather than Management events. The Data event group covers inference, batch, file, skill, model, user profile, and usage and cost report operations. It also covers Claude Managed Agents operations, except vaults and webhooks, which are Management events logged by default.

To record batches and file operations, the team must explicitly configure data event logging in CloudTrail. That logging incurs additional CloudTrail charges, which belong in the team's budget.